**I'm drawing a data-flow diagram for Claude Desktop in third-party mode. We might use Bedrock, might use Google's Agent Platform. Who actually receives the prompts and replies?**

With either provider, Claude Desktop on third-party (3P) transmits user data, prompts, and completions to two kinds of recipient: your organization's cloud service provider, and any remote MCP servers you choose to configure. If you configure no remote MCP servers, the cloud provider is the only one of the two that belongs on your diagram.

Add a conditional arrow to Anthropic for Google Cloud's Agent Platform. When your organization turns on data sharing for a Claude model on that provider, Anthropic also has access to users' prompts to that model and to the model's responses.